**Error handling that watches only 4xx and 5xx misses Fable 5.2 declines**

A client that branches on HTTP error codes will treat a declined Claude Fable 5.2 request as a normal success, because the Claude API returns 200 when safety classifiers turn the request down. No other model steps in by default; the request ends there unless the opt-in beta `fallbacks` parameter was sent. The marker to test for is `stop_reason: "refusal"` in the JSON body, shown here in bash with jq:

```bash
if [ "$(echo "$response" | jq -r '.stop_reason')" = "refusal" ]; then
  echo "request declined"
fi
```